One paused turn in ten was enough to put the plain 5-minute prompt cache in last place on Anthropic's 20-issue triage job, at $4.50 USD per session on Claude Fable 5.1 and $4.16 on Claude Fable 5.2. Using the 1-hour cache brought those bills down to $2.96 and $2.82. Lower still, at $2.36 and $2.29, was the 5-minute cache held warm by resending the same prefix with `max_tokens: 0` at 4-minute intervals, a call known as a keep-alive request.